**What is this "agent view" thing Anthropic added to Claude Code?**

Agent view is a feature of Claude Code that Anthropic introduced on May 11, 2026. It gives you one place to manage all of your Claude Code sessions. The feature lives in the CLI, the command-line interface you use from a terminal, and Anthropic describes it as improving how you visualize and interact with your sessions there. In practice, you see your sessions as a list of rows, check which ones need you, and move between them. At launch it was offered as a Research Preview.